A managed IT provider maintains a connector that loads a client's cloud conversations with Claude into a log analytics tool. The parser uses strict enumerations and throws an error on any value or key that it has not seen before.

That design is fragile for remote sessions in the Compliance API, available to Claude Enterprise organizations, because new statuses and product surfaces ship over time. Records from `GET /v1/compliance/apps/sessions/remote` carry `status`, such as `active` or `archived`, and `product_surface`, the product that created the session, such as `cowork_remote` or `claude_tag`.

A forward-compatible handler does two things. It passes unrecognized `status` and `product_surface` values through instead of rejecting the record, and it ignores fields that it does not expect. The developer relaxes both checks so that the connector keeps working when new values appear.